`content.type` on an `advisor_tool_result` block names the variant returned by a successful call to the Claude Messages API advisor tool (beta), through which an executor model consults an advisor model. The advisor model determines the variant. `advisor_result` holds plaintext advice in `text`, while `advisor_redacted_result` holds encrypted advice in `encrypted_content`. A plaintext result from `claude-opus-4-8`:

```json
{
  "type": "advisor_tool_result",
  "tool_use_id": "srvtoolu_abc123",
  "content": {"type": "advisor_result", "text": "Use a channel-based coordination pattern."}
}
```